An open-source maintainer keeps leaving the same comment on bug reports because her labeling bot misses issues that are ready for design work. She wants those comments to change how the bot behaves.

Warp, the AI-powered terminal built on the Claude Platform, handles this with a scheduled "update triage" agent. Its issue triage agent runs from an inner skill, a plain file holding knowledge about what each label means. In Warp's example, the improver agent read maintainer comments, picked out the concrete feedback signals, and proposed the smallest edit that captured them. It then opened a PR changing the inner skill so that the "ready to spec" label is applied when an issue describes a real problem, even though the exact UI or UX shape is not yet defined. That label tells a contributor that product and technical specs can be started.